**Q: Our tooling silences Datadog monitors with a `/mute` call that I can't find in Datadog's API reference anymore. What happened to it, and what should we use?**

The `datadog-api` skill's endpoint reference, in Anthropic's claude-tag-plugins repository, labels `POST /api/v1/monitor/{id}/mute` and `POST /api/v1/monitor/{id}/unmute` as legacy endpoints that were removed from the API reference but still respond. Mute takes `{"scope":"host:foo","end":<unix_s>}`, and unmute takes `{"scope":"...","all_scopes":false}`.

The skill prefers a v2 downtime, which suppresses monitor notifications. To mute one monitor, create a downtime with `POST /api/v2/downtime` and set `monitor_identifier.monitor_id`:

```
"monitor_identifier": {"monitor_id": <id>}
```

To unmute, cancel that downtime with `DELETE /api/v2/downtime/{id}`.